**We're about to start our first AI pilot, and I was planning to have each team fill in a spreadsheet by hand every week to show how it's going. Is that what Anthropic recommends?**

Not as the main method. Anthropic's Enterprise AI Transformation Guide recommends implementing automated data collection wherever possible when you measure a pilot's impact and adoption. It gives two reasons: automation helps ensure that the measurements are accurate, and it reduces the burden of manual reporting on the people involved. The guide adds that collecting this data is itself "a great use case for AI." Its wording is "wherever possible," so the advice is to automate what can be automated in place of the hand-filled spreadsheet.